Two administrators want Claude Code mods, the plugins that run code inside Claude Code, to stay available under different limits.

Farid, at a hardware maker, trusts a few marketplaces outside claude.ai and wants any mod from those. In managed settings he does three things: he sets a marketplace allowlist without `skills-dir`, sets `disableSideloadFlags` to `true`, and stops plugins synced from claude.ai. Each step closes a different route by which a mod can load.

Beth, at a web agency, lets people choose any mod but wants her own mod checking the others. She installs her organization's mod and lists it with `sec-default@builtin`, the built-in guard, in `prependPlugins`:

```json
{
  "prependPlugins": ["acme-guard@acme-tools", "sec-default@builtin"]
}
```

Here `acme-guard@acme-tools` is her mod, installed so that it counts as the organization's. Leaving `sec-default@builtin` out of the list removes the guard.